**Q: I just created my first Claude Security project and the scan is still going. Do I have to keep this tab open?**

No, you can leave the page. The first scan of a project in Claude Security (in beta on Enterprise plans) is called the baseline scan, and it may take several minutes or several hours depending on how large the repositories are. It keeps running after you navigate away.

You can get an email about the result, provided you have enabled email notifications for Claude Security. That message arrives when the project's scan completes and the project has new findings, meaning vulnerabilities that Claude reported. Both conditions apply, so the email is tied to a completed scan that turned up something new.